Suppose a Go program has submitted a set of asynchronous requests through Claude's Message Batches API and now needs to call the job off. The program passes the batch's ID, followed by an empty params struct, to the cancel method of the batches service. The Go SDK expects a params struct after a batch ID even when there is nothing to put in it, so the empty braces stay in the call:

```go
canceled, err := client.Messages.Batches.Cancel(ctx, batch.ID, anthropic.MessageBatchCancelParams{})
```

The method is `client.Messages.Batches.Cancel`, and its struct is `MessageBatchCancelParams{}`.